"Luis's rate reads USD 32.00 this period, USD 29.50 last period." A raise like that is asked about before it is used, and a pay cut would be too, with both rates and the effective date shown. The owner is likewise questioned when a worker moves from hourly to salary or from employee to contractor, appears without a hire record, drops off since the previous run, or is salaried with hours hinting at an unpaid partial week. These are the pay setup anomalies of the payroll-prep skill in Anthropic's Small Business plugin.